**Q: What's the formula for MAD filtering in single-cell QC?**

MAD stands for Median Absolute Deviation. The scverse QC guidelines in the single-cell-rna-qc skill, from Anthropic's bio-research plugin, define it and the outlier bounds like this:

```
MAD = median(|X - median(X)|)
Outlier bounds = median ± n_MADs × MAD
```

The first line takes the absolute distance of each value from the median of X and then takes the median of those distances. The second line sets the bounds at a chosen number of MADs, `n_MADs`, above and below the median. The guidelines recommend 5 MADs for log-transformed count depth and gene counts, and 3 MADs for raw mitochondrial percentage.